**An upgrade of self-hosted Claude Managed Agents died on me. I'm nervous that running the schema migration twice will wreck the database. Is a retry off the table?**

Retrying is the intended fix, because the database migration is safe to repeat. Work through three steps: read the logs, fix whatever caused the failure, and start the new release again.

The logs to read are the migration log, which covers the schema change that runs before the servers start, and the server log, which covers what follows. One case on Kubernetes needs an extra check: if `helm upgrade` hung or timed out, look at the migration Job's status before retrying, because that Job keeps running after Helm gives up.